**Custom handling when a tool call needs permission**

When a tool call in a Claude Agent SDK agent needs a permission decision, the application can run its own code to handle it. The way to do so is to register a callback, known as a hook, on the event that fires at that moment. That event is `PermissionRequest`, usable from the Python SDK as well as the TypeScript SDK.